**Worked Example: One Ralph Loop Session, Pass by Pass**

A developer is starting a new project that has an automated test suite. The marketplace listing for Ralph Loop, a plugin for Claude, describes its technique as ideal for greenfield development (building something new) with automated verification. It also names well-defined projects with clear success criteria and any task open to iterative refinement. The developer decides to use the plugin.

**Launch.** A session begins with the `/ralph-loop` command, followed by a quoted prompt and options. The developer follows this form and substitutes a description of the project for the placeholder:

```
/ralph-loop "your prompt here" --max-iterations 10 --completion-promise "DONE"
```

**End of the first pass.** Suppose Claude changes some files and the session moves to exit. Ralph Loop uses a stop hook, which intercepts session exits, to catch that moment. The plugin then re-feeds the developer's prompt automatically, so nothing has to be retyped.

**Start of the second pass.** The prompt is the same text as before. The project, however, is not returned to its starting state, because the plugin preserves all file modifications and the git history between iterations. The changes from the first pass are still in place when the second one begins, and the same holds for each later pass.

**A change of plan.** Partway through the run, the developer decides to stop. Cancellation is available at any time with a separate command:

```
/cancel-ralph
```

Entering it cancels the running Ralph Loop session.